**Questions and Answers: Using Supersql With Your Own Database**

*Can Claude reach my database through the Supersql plugin alone?*
No. The listing for Supersql, a plugin in the Claude marketplace, says that your own databases need the Supersql app on your Mac and that Claude cannot reach them without it.

*What is the Supersql app?*
The plugin's `supersql-app` skill describes it as a SQL client and database client that runs on Mac, iPhone and iPad. It works with Postgres, SQLite, DuckDB and data files. When you open a folder in it, the folder becomes a project and its data files serve as tables. For Claude's access to your own databases, the listing specifies the app on a Mac.

*Which agents can work on my databases, and how?*
The `supersql-agents` skill names Claude Code, Claude Desktop and Cursor. They connect through the local MCP (Model Context Protocol) server of the Supersql app on a Mac, and they work on your own Postgres and SQLite databases.

*What level of access do those agents have?*
The skill describes the access as read only.

*Will I be asked for a password?*
The listing states that Supersql never asks for a password.

*Where is the help for getting a Postgres connection working?*
The `supersql-connect-database` skill covers connection strings that work for Postgres on PlanetScale, Supabase, Neon, AWS RDS or a server of your own. Its topics include whether to use the direct address or the pooler (the host's connection pooler), TLS encryption, a role that can only read, and connection errors.